**The `@AGENTS.md` import on Windows (Claude Code)**

The `@AGENTS.md` import is the right way to share `AGENTS.md` with Claude Code when you, or anyone who clones the repository, works on Windows. Put it in a regular `CLAUDE.md`:

```markdown
@AGENTS.md
```

The alternative, symlinking `CLAUDE.md` to `AGENTS.md`, has two problems there. Windows requires Administrator privileges or Developer Mode to create a symlink. Git also checks out a committed symlink as a plain text file unless `core.symlinks` is enabled, so that clone gets a one-line `CLAUDE.md` where the instructions should be.